**Q: Our analysts tend to name a risk and move on. Does the initiating-coverage skill in Anthropic's financial-services repo expect more than a description for each one?**

It does. For every risk in Task 1 (Company Research), the initiating-coverage skill tells Claude to do four things: describe the risk clearly, quantify its impact if possible, note its likelihood and severity, and identify mitigating factors.

Quantification carries a condition, since it applies where putting a number on the impact is possible. The other three instructions have no such qualifier. All of this has to fit in the 50-100 words that Step 6 (Risk Assessment) allots to each risk.